Seven of the Mixpanel connector's tools for Claude concern projects, events and properties. They are Get-Projects, Get-Events, Get-Event-Details, Get-Property-Names, Get-Property-Values, Edit-Event and Edit-Property. Five of these names start with Get and two start with Edit. The connector, listed in the Claude marketplace, lets users query and manage Mixpanel data in Claude.